Given a site URL, a logo or a set of colours supplied by the user, a beehiiv publication's post theme can be brought in line with its brand colours and style. The post template theme and the footer are set to match as well. This matching is what brand-newsletter does, one of the items included with the Beehiiv plugin in the Claude marketplace.